A small law-office scheduling assistant, written in Python, has run untouched for ages. Its maintainer hears that the Claude API now speaks a newer edition and goes hunting for a setting to flip in his code.

With the Anthropic Python SDK (the `anthropic` package), the switch is the package itself. Each request to the Claude API is made against an API version, and the SDK uses whichever API version was current on the release of its major version, the first number in a version like 2.0.0. To reach a newer API version, he upgrades to a new major version of the SDK. Version 2.0.0 is the first that uses `2026-10-21`, and Anthropic's guide "Migrating to API version 2026-10-21" covers that upgrade. After upgrading, he can confirm what the assistant actually loads:

```python
import anthropic

print(anthropic.__version__)
```